When a Visual Studio console project is prepared for the Zoom Meeting SDK, it defines `WIN32`, `_CONSOLE`, and both Unicode symbols, `_UNICODE` and `UNICODE`, followed by `%(PreprocessorDefinitions)`. A Debug configuration additionally defines `_DEBUG`. These values go into the Preprocessor → Preprocessor Definitions field of the C/C++ settings, as laid out in the Visual Studio template of the Meeting SDK Windows reference that comes with the partner-built Zoom plugin for Claude.